Some Claude Enterprise organizations let their own tooling inform members whether a request for a higher spend limit was granted or refused. When that is how requesters hear the outcome, say so on the Spend Limits API call that resolves the request by passing `suppress_notification: true`. The flag applies to approvals and denials alike. An approval in the Python SDK looks like this:

```python
client = anthropic.Anthropic()

client.beta.organization.spend_limits.increase_requests.approve(
    "slir_01AbCdEfGhIjKlMnOpQrSt", amount="75000", suppress_notification=True
)
```